**A colleague says she tried to bring the Claude Meetings assistant into a call and was turned down. Can I see that refusal anywhere, and will it tell me why?**

Yes to both. Query GET `/v1/compliance/activities` in the Compliance API for the type `meeting_assistant_access_failed`. That activity is recorded when a request to start the Claude Meetings assistant was refused, and equally when a request to stop it was refused. The `reason` field explains the refusal with one of six values:

- `external_attendees`
- `feature_disabled`
- `not_authorized`
- `restricted_org`
- `unspecified`
- `unverifiable`

The record also has an `actor` and an optional `created_at`, which help you match it to your colleague's attempt.

```
GET /v1/compliance/activities?activity_types[]=meeting_assistant_access_failed
```